# Troubleshooting: Claude sends tool calls one at a time

**Symptom.** Your application gives Claude a `set_reminder` tool, and a user asks for two reminders on the same date. Claude requests the first reminder, waits until your server returns the result, and then requests the second reminder in another message. The user sits through extra round trips for work that could have happened simultaneously.

**Background.** This is not a limit of tool calling. A tool use block is Claude's request to run one tool, and a single assistant message can hold several of these blocks, which lets multiple tools run in parallel. The Claude Academy course "Claude with Google Cloud's Vertex AI" describes the difficulty as one of consistency: Claude is able to send both calls together, yet it often sends separate responses. The course states this for Claude generally, without naming a model version.

**Fix.** Give Claude a batch tool. This is a tool named `batch_tool` that you define yourself, and its input is a list of calls to your other tools. Your code runs every call in the list and returns the outputs together.

**What to expect afterward.** Claude becomes much more likely to group related operations, although the course calls this more likely rather than guaranteed. For the reminder request, you should see one `batch_tool` call that contains two `set_reminder` invocations, such as "Dr appt" and "Taxes due".

**How to check.** Count the messages in the exchange. A batched exchange consists of the user's request, one Claude response holding the batch call, and one follow-up that carries all the results. Dropping the extra back-and-forth lowers latency and makes the application more efficient.